**Q: Our Claude Desktop devices have a managed profile, so users are locked into our cloud provider setup no matter what they sign in to. Right?**

Not by default. On Claude Desktop 2.37337.0 or later, a user who signs in to any organization that uses the Enterprise Admin Console can move a device off a managed profile.

To prevent that, set `deploymentMode` to `3p` in the profile. Devices on versions before 4.16336.0 also need `disableDeploymentModeChooser`. To allow only your organization, set `forceLoginOrgUUID`, which can be used alongside the console. For any Claude Desktop on 3P (third-party provider) deployment, deliver the main configuration one way per device.